**Getting input files into a provider-backed self-hosted session**

When a Claude Code self-hosted environment (public beta for Team and Enterprise plans) calls the model through Amazon Bedrock or Google Cloud's Agent Platform, a session has two good places to find input files: the repository and the runner that executes it. Attaching a file from claude.ai or from the mobile or desktop app doesn't work, since the attachment never arrives. Files don't come back to the developer through Claude's file-sending tool either, because on these providers Claude can't return them with `SendUserFile`.